# Worked example: listing Compliance API keys in Python

A platform engineer wants a table of the Claude Compliance API keys in use. The effective organization settings endpoint, `GET /v1/compliance/organizations/{organization_id}/settings`, supplies one in its `api_keys` array, which covers the keys configured for the organization hierarchy. With the parsed JSON response in `body`:

```python
for key in body["api_keys"]:
    print(
        key["id"],
        key["name"],
        key["created_at"],
        "active" if key["is_active"] else "deactivated",
        key.get("expires_at") or "no expiry given",
        key["created_by_id"] or "no creator ID",
        ", ".join(key["scopes"]),
    )
```

**Reading the rows**

No sorting is needed for a chronological table, since the array is ordered by creation time ascending. Each object has the `type` `"compliance_api_key"`, and `scopes` holds the permission scopes granted to the key. Secret values are never part of the response.

A row marked "deactivated" is a key that is shown for audit visibility and cannot authenticate requests. A null `expires_at` marks a key that does not expire; otherwise the field gives the time at which the key stops authenticating. A null `created_by_id` has two possible causes: automation created the key, or the creator's account is gone.

**The calling key affects the rest of the response**

The engineer notices that `verified_domains` is not in `settings`. It is one of five settings about the whole parent organization, along with `identity_providers`, `organization_creation_blocked`, `connector_domain_guard_enabled` and `centralized_management_enabled`. Only keys that are not restricted to a single organization receive them. Once they are visible, `organization_creation_blocked` and `connector_domain_guard_enabled` can be true only while the parent organization has a verified domain.